**Will a Claude Tag block entry with no `methods` only stop reads?**

*I know allow entries start out with a few read-style methods. Presumably block entries get the same starting set?*

They don't. In the Claude Tag API (beta, Claude Enterprise organizations only), the default for `methods` depends on the entry's action. Add a domain entry to a Bundle without that field, and an allow entry gets `GET`, `HEAD` and `OPTIONS`, while a block entry gets every method.

To choose methods yourself, list any of seven values: `GET`, `HEAD`, `POST`, `PUT`, `PATCH`, `DELETE` and `OPTIONS`. Sending `null` matches every method. This allow entry includes `POST`, which the default omits:

```json
{
  "match": {"hosts": ["api.example.com"], "methods": ["GET", "POST"]},
  "action": {"type": "allow"}
}
```